# Modules and Authentication Across the Rivet Scenarios

The partner-built Zoom plugin in the anthropics/knowledge-work-plugins repository is a Claude plugin for planning, building and debugging Zoom integrations. Its rivet-sdk skill describes five high-level scenarios for Rivet, the SDK whose client modules wrap Zoom API calls. The five are a Team Chat standup bot with channel intelligence, an ISV (independent software vendor) admin automation service, Video SDK API operations with a recording workflow, an AWS Lambda event receiver deployment, and a multi-tenant event router.

Three of these scenarios pair specific modules with a specific authentication model. S2S in the table means server-to-server.

| Scenario | Rivet modules | Authentication |
|---|---|---|
| Team Chat standup bot | `ChatbotClient` and `TeamChatClient` | Client Credentials for the chatbot; User OAuth or S2S for the Team Chat APIs |
| ISV admin automation service | `UsersS2SAuthClient` and `MeetingsS2SAuthClient`, optionally `AccountsS2SAuthClient` | S2S OAuth |
| Video SDK API operations and recording | `VideoSdkClient` | Video SDK JWT |

The standup bot is the one row with two authentication arrangements at once. Its chatbot half relies on Client Credentials, while its Team Chat half leaves a choice between User OAuth and S2S. The admin service involves no such choice, since S2S OAuth covers it, and its third module is an optional addition.

The Video SDK row differs in kind because it uses a JWT instead of OAuth. The skill treats confusion on this point as a risk: a developer may supply the wrong credential type, mixing up an OAuth client with the Video SDK key and secret.